**Q: Okay, I'd like to try asking Claude about my bank account. Where do I even begin? I assume I look for something in the sidebar?**

Yes, the sidebar is the place to look. The feature is called Personal Finance in Claude, and Anthropic's instructions from the November 5, 2026 beta announcement are brief: "When you see Personal Finance in the sidebar, open it and connect one account." A single bank or card account is the suggested first step, and you connect it by signing in to your bank yourself. Anthropic said the beta would start rolling out that week on the Pro, Max, and Ultra plans in the US.